An editor's auto-import keeps guessing wrong in a Laravel app for scheduling community-theatre rehearsals. The developer is typing `use` lines by hand and needs a rule for which prefix each long class name takes.

The Claude PHP SDK divides the parameter classes of Managed Agents (beta) between namespaces. Classes that describe an agent come from `Anthropic\Beta\Agents`: the toolset, the permission policy, the web tool configs and the classes for MCP servers (external tool servers). The reference to an existing agent that is passed when creating a session comes from `Anthropic\Beta\Sessions`, even though its name contains "Agent":

```php
use Anthropic\Beta\Agents\BetaManagedAgentsAgentToolset20260401Params;
use Anthropic\Beta\Agents\BetaManagedAgentsAutoPolicy;
use Anthropic\Beta\Agents\BetaManagedAgentsMCPToolsetParams;
use Anthropic\Beta\Agents\BetaManagedAgentsWebSearchToolConfigParams;
use Anthropic\Beta\Sessions\BetaManagedAgentsAgentParams;
```

A file that defines the agent and also starts a session with `BetaManagedAgentsAgentParams::with(id: $agent->id, version: $agent->version)` therefore imports from both.